**I left out `marketplace_id` to keep things simple and got `skill_name_taken`. How are those two connected?**

Omitting the field chose the destination for you. In the Claude Enterprise Plugins API, `POST /v1/organizations/plugins` without a `marketplace_id` puts the plugin in your organization's library marketplace, which is created on first use. A plugin going into that marketplace fails with `409` `skill_name_taken` when one of its skills has the same name as an organization skill. The conflict concerns the skill's name, so look at the skills bundled in your upload rather than at the plugin's own name. You can resolve it in two ways: rename the skill inside the plugin and upload again, or remove the organization skill in claude.ai.